**Always loaded or loaded on demand**

Some material should be present in every conversation about an initiative, while other material matters only for certain tasks. Anthropic maps these two needs to two Claude features. On-demand loading, which spares the context window, is how Skills deliver procedural knowledge and executable code when a task calls for them. Constant availability of static background reference is what Projects give. The distinction is drawn in the March 5, 2026 guide titled "Skills explained."